Workforce Identity sign-in for Vertex in Claude Desktop on 3P opens the system browser unless configured otherwise. That flow needs a redirect URI registered with the identity provider: `http://127.0.0.1:<port>/callback` in general, or `http://127.0.0.1/callback` for Entra. The alternative is to run sign-in through the OS Microsoft Entra broker. The choice between the two values, `browser` and `broker`, is made in `inferenceVertexWorkforceAuthFlow`, an enum supported since 1.25927.0.